**Batch processing and tool use as partners to PDF support**

Batch processing, through the Message Batches API, handles PDFs at high volume by processing many of them in one request. Tool use serves another purpose: it has Claude extract specific information from a document for use as tool inputs. Each is a Claude API feature that can be combined with PDF support, the capability that lets Claude read a PDF's text, pictures, charts and tables.